A customer page needs a session object in hand before it can listen for co-browsing events or start sharing with a support agent. The co-browsing guide in the Zoom plugin for Claude (anthropics/knowledge-work-plugins) gets that object from an initialization callback, which receives `{ success, session, error }`. Only on success does the page keep it:

```javascript
if (success) {
  sessionRef = session;
}
```

The callback is the second argument, after the settings object, to the Zoom Cobrowse SDK's initializer, `ZoomCobrowseSDK.init(settings, callback)`.